**Q: We haven't set up any connectors yet. I figured the Claude for Healthcare procedure-coding skill would just suggest HCPCS Level II codes from what the model already knows. Is that how it works?**

That assumption is mistaken. For HCPCS Level II coding, the procedure-coding skill requires an MCP connector named `hcpcs_codes`, which supplies tools for searching, looking up, validating and listing codes. The skill's README in anthropics/healthcare states that it "will not propose Level II codes from memory." You therefore need `hcpcs_codes` configured before you can use the skill for Level II items such as supplies, devices, observation or screening services. CPT is treated differently: its connector, `cpt_codes`, is optional.